`to_custom_tool` below is a small Python function that builds one Claude Managed Agents (beta) `custom` tool declaration from one Model Context Protocol (MCP) tool. The MCP `name`, `description` and `inputSchema` map one to one onto the declaration's fields.

```python
from typing import Any, cast
from anthropic.types.beta import BetaManagedAgentsCustomToolParams
from mcp import types


def to_custom_tool(tool: types.Tool) -> BetaManagedAgentsCustomToolParams:
    return {
        "type": "custom",
        "name": tool.name,
        "description": tool.description or tool.name,
        "input_schema": cast(Any, tool.inputSchema),
    }
```

The `cast` hands the schema dictionary to the SDK's typed parameter unchanged, and the tool's name fills in when the description is missing. The function sets no `permission_policy`, so add one to each tool.